A spreadsheet-analysis agent starts losing Claude's earlier reasoning partway through some sessions. The developer compares request bodies from before and after the break and finds no edit to the history or the tool list. The only recent deploy turned on a beta header.

Ordinarily headers are irrelevant here. Preserved thinking on the Claude API verifies each replayed thinking block with a prefix check, which confirms that the conversation before it is unchanged, and request headers are not part of that prefix. There is one exception. A beta that makes the API inject a tool server-side, such as code execution or the web-search fallback, changes the tool set even when the request body is identical. The developer should check whether the newly enabled beta is one of these and whether it switched on mid-conversation. Other header differences can stay out of the bug report.